Developers who want deeper or shallower reasoning from Claude Fable 5.2 or Claude Mythos 5.2 adjust how much the model thinks instead of toggling thinking on or off. Both of these Claude API models run with adaptive thinking permanently enabled. The setting that controls thinking depth on them is the effort parameter.